A developer who wants to log every model call a Managed Agents agent makes during its loop can't do it with a client-side interceptor in the Anthropic SDK. Those inner calls are invisible to SDK middleware. What middleware does capture is the traffic from your own SDK client to the Managed Agents API, so logging or timing code registered there reports on those client calls. Using middleware with Managed Agents is a beta capability.